The developer of a recipe-publishing site built a nutrition agent and a copy-editing agent, then listed both for her lead agent. In the session's threads she finds helpers that she never created, and she wants only her tested ones used.

Those helpers are inline agents, unsaved agents defined on the spot when work is handed out. In Claude Managed Agents (beta), they are enabled by default under `subagents` (direct delegation) and under `workflows` (background programs that run many agents). Listing agents does not switch them off.

To permit only listed agents, set this under `subagents`, under `workflows`, or under both:

```json
"inline_agents": { "type": "disabled" }
```

Each setting has its own switch, so she disables both to cover every path. Any setting with inline agents off must list at least one agent in `predefined_agents`. This applies to the `multiagent_20261001` type, which is unavailable on Amazon Bedrock.